**Q: My understanding is that the Sumsub integration for Claude only reads data and can't start onboarding anyone. Is that right?**

No. According to Sumsub's Claude marketplace listing, the integration lets you onboard applicants and generate verification links as well as retrieve information. On the retrieval side, it pulls live data in five areas: identities, businesses, transactions, AML (anti-money-laundering) screening cases and fraud networks. The listing says all of this happens in plain language, so both onboarding actions and data lookups are requests you make to Claude in ordinary words after connecting your Sumsub account.